`voyageai.Client` supplies the embeddings for the Python `VectorDB` class in the Claude Cookbook guide to retrieval augmented generation (RAG), published July 2, 2024. The class builds this Voyage AI client from the `api_key` it receives, or from the `VOYAGE_API_KEY` environment variable when no key is passed. Texts go to the client's `embed` method with the `voyage-2` model, 128 at a time, and the vectors are read from the `embeddings` attribute of each result.

```python
if api_key is None:
    api_key = os.getenv("VOYAGE_API_KEY")
self.client = voyageai.Client(api_key=api_key)
```